Eight skills for MongoDB work come packaged in one Claude plugin. Schema design is handled by `mongodb-schema-design`, search by `mongodb-search-and-ai`, query performance by `mongodb-query-optimizer`, and client connections by `mongodb-connection`. Stream processing belongs to `mongodb-atlas-stream-processing`, queries written from natural language to `mongodb-natural-language-querying`, and Queryable Encryption size estimates to `mongodb-qe-size-estimation`. The remaining one is simply called `mongodb`. The plugin containing all of them is MongoDB Atlas (Managed MCP).